Consider a Claude app whose prompt won its eval rounds at one effort level and is then moved down a notch to save money. The evidence for that prompt was gathered with more thinking available, and it may not carry over to less. Whether it does is an open question, since the direct interaction between prompt and effort is unmeasured. An eval-driven cost-reduction search covers this risk by making its final effort re-sample a test of the whole (model, prompt, effort) configuration, called the joint confirm.